# Version questions about skills in Claude Desktop (Claude for Government)

Skills are reusable instructions that Claude loads when a task matches them. Several details of working with them depend on the Claude Desktop version.

**Where is the list of my skills?**
It is under **Plugins > Skills**, or **Customize > Skills** on earlier versions. There you can turn the skills that you created or uploaded on or off, and opening one of those skills lets you delete it.

**Why don't I see Create a plugin, Upload plugin, or Save plugin?**
If you're allowed to create skills and your Claude Desktop version is earlier than 19.39161.0, the labels differ:

| Current label | Before 19.39161.0 |
|---|---|
| **Create a plugin** | **Create a skill** |
| **Upload plugin** | **Upload skill** |
| **Save plugin** | **Save skill** |

**Which version do I need to save a skill from Chat on Windows?**
You need Claude Desktop 4.16336.0 or later, both to save and to update a skill that way. The method, for users who may create skills, is to hand Claude existing instructions in Chat, request a file named `SKILL.md`, and select **Save plugin** on the file shown.

**Why does my older upload contain only `SKILL.md`?**
Uploads made before Claude Desktop 2.19675.1 kept the instructions and none of the other files. After updating the app, upload the original file again and choose **Upload and replace**. Any changes you made to the skill are overwritten.